**Replacing `EnumSchema` in MCP's `schema.json`**

The `EnumSchema` definition in the Model Context Protocol (MCP) specification's `schema.json` once allowed only single selection and added titles in a non-standard way. A replacement was drafted as a JSON meta-schema written against JSON Schema draft-07, opening with `"$schema": "https://json-schema.org/draft-07/schema"`. That draft appears in SEP-1330, created on 2025-08-11. It shows the accepted design only. Later protocol changes do not appear in it, and the current specification takes precedence wherever the two differ.